**When servers in `.mcp.json` load**

`.mcp.json` lists a project's Model Context Protocol (MCP) servers, which give Claude access to external tools in Claude Code. In interactive sessions, the servers that you have approved load when the session begins. Their tool schemas follow a different schedule: by default they are deferred, and they load on demand via tool search.